# Exercise with solutions: three MCP servers, one `mcp-proxy`

You operate the Claude Enterprise MCP tunnel stack on Docker Compose. Its proxy, `mcp-proxy`, is configured in `config/mcp-proxy.yaml`. Work out each answer before reading the solution.

**Problem 1.** A search server listens at `search.corp.example`, port 8443, over HTTPS. What is the route, and is the route enough?

*Solution.* `routes`, the one required field, has no default and maps a name to `scheme://host:port` without a path. The route alone is not enough: an `https://` route also needs `upstream.tls.ca_file` or `upstream.tls.include_system_cas: true`.

**Problem 2.** That server's certificate comes from your own CA, which isn't in the image. Write the configuration.

*Solution.* Give the path of a CA bundle in `ca_file`, which has no default:

```yaml
routes:
  search: https://search.corp.example:8443
upstream:
  tls:
    ca_file: /certs/corp-ca.pem
```

The bundle must be mounted in the proxy's container. On Docker Compose, use a read-only bind mount on the `mcp-proxy` service. Helm uses `gateway.extraVolumes` and `gateway.extraVolumeMounts`.

**Problem 3.** A second server has a certificate from a public CA. What changes?

*Solution.* Set `include_system_cas: true` under `upstream.tls`. It is `false` by default, and `true` makes the proxy trust public CAs and any CA added to the image.

**Problem 4.** A third server produces `IP validation failed` in the proxy log. Should you set `disable_ip_validation`?

*Solution.* No. That setting, like allowing `0.0.0.0/0`, removes the protection against server-side request forgery. If the address is legitimate, such as one in a Kubernetes Service range outside RFC 1918, add its narrowest covering range (for example `100.64.12.0/22`) to `upstream.allowed_ips`, along with the private ranges that the other servers use.